**Questions and answers: revocation and permission policies in self-hosted Managed Agents**

These answers apply to Claude Managed Agents (beta) when you run the sandbox and its worker yourself. The environment service key, `ANTHROPIC_ENVIRONMENT_KEY`, authorizes the worker to poll one environment's work queue and to submit results to sessions. Workers that use Managed Agents through a cloud platform authenticate with that platform's credentials instead.

**Will Anthropic tell me if someone stole my environment service key?**
Don't count on it. Anomalous usage patterns are something Anthropic can detect, but whether a key has been compromised is something it cannot know. Suspicion on your side is enough reason to act: revoke the key and generate a replacement right away.

**How soon does a revoked key stop working?**
On the worker's next call. Every request is checked for revocation.

**My custom tool has a permission policy. Can the agent still get at the tool's credentials?**
Yes, if they are reachable from the worker's host. A permission policy governs whether the model's call to a tool runs. Code on the same host can go to the custom tool's code or credentials directly, and the policy doesn't stop it. That includes the `bash` commands that the agent runs.

**How do I make `always_ask` or `auto` hold for a custom tool?**
Serve any custom tool that needs either of these permission policies from a process that the sandbox can't reach. Anthropic is unable to enforce a policy against code running on the worker's host, so the placement of the process provides that protection.